**Q: A colleague told me the litigation-legal intake will call it out if we haven't put an outside firm on a medium-risk matter. Is that right?**

Yes. The `/matter-intake` skill in the litigation-legal plugin (anthropics/claude-for-legal) tells Claude to flag any matter whose risk is medium or higher and which has no outside counsel assigned.

The outside counsel step also collects the details of the engagement: the firm, the lead partner, the lead partner's email, the engagement letter status (`signed | pending | none`), and the budget authorization, meaning the amount and who approved it. The email matters later because the plugin's `/oc-status` command uses it to draft status requests. If the engagement letter is signed, the skill also asks for its path.